**Token counts are fine, but can I see how many messages the tool runner is carrying at each turn? This is Python, using the beta `tool_runner`.**

Yes. Inside the loop, copy the history out of `runner._params["messages"]` and take its length. The Claude Cookbook tutorial on automatic context compaction (November 24, 2025) uses this with the Anthropic Python SDK, where `runner` comes from `client.beta.messages.tool_runner(...)`:

```python
turn_count = 0
for message in runner:
    messages_list = list(runner._params["messages"])
    turn_count += 1
    print(f"Turn {turn_count:2d}: Messages={len(messages_list):2d}")
```

In the tutorial's baseline on `claude-sonnet-4-6`, which ran without compaction (automatic summarization of the history), that count read 1 on the first turn, 3 on the second and 73 on turn 37.